# Questions and Answers on the `/analyze-option-vol` Report

These questions concern the report produced by `/analyze-option-vol`, a command in the partner-built LSEG Financial Analytics Plugin in the anthropics/financial-services repository.

**What appears at the top of the report?**
The key vol finding leads. It says whether implied volatility, the volatility reflected in option prices, is rich or cheap relative to realized volatility, which is measured from historical prices.

**What comes after the lead finding?**
The surface summary, the option pricing and the detailed comparison follow, in that order.

**Which components does the report contain?**
There are five: a vol surface summary table, a Greeks table, an implied versus realized comparison, a vol regime assessment and strategy recommendations. Greeks are option price sensitivities such as delta and vega.

**Where do the realized vol numbers come from?**
The command calls `tscc_historical_pricing_summaries` with `interval: "P1D"` and `tenor: "1Y"`. It uses the close-to-close method and computes realized vol over 20-day, 60-day and 90-day windows.

**How is realized vol set against implied vol?**
Each realized window is compared with the matching implied vol tenor, a tenor being the time to expiry.

**Which measures are taken from the volatility surface?**
Once the surface has been generated, the command pulls out ATM (at-the-money) vol for every tenor, along with the 25-delta risk reversal and the 25-delta butterfly. The risk reversal describes skew between calls and puts, and the butterfly describes the curvature of the smile.